**Completed versus rejected tool calls in Claude Code telemetry**

A rejected tool call leaves no result record in Claude Code's OpenTelemetry export, so anyone counting rejections needs the tool decision event (`tool_decision`) instead. Result records exist only for tools that finished executing. With telemetry enabled and `OTEL_LOGS_EXPORTER` configured, those completed executions arrive under the event name `claude_code.tool_result`.